Most Claude Compliance API activities become queryable within 1 minute, but one deletion record can lag by hours or days. It follows the deletion of a cloud session's chat by the Compliance API or by a retention policy, and it is stamped with the deletion time in `created_at`, which places it in a window that may already have been read. Re-querying older windows and deduplicating on `id` picks it up. Sessions removed because a user deleted a scheduled task never get one. The activity type is `ccr_session_deleted`.